**A 404 on some flagged messages but not others**

A travel-booking assistant runs on Claude Platform, and its backend sends some requests to Claude with a user profile. Anthropic sends the company a Safety Case, which is a case listing flagged messages to investigate. The on-call engineer's script reads most of them with an access token scoped to `flagged_messages:read`, but two come back as 404 errors, and both were sent with a user profile.

This is how the Safety Cases API (beta) behaves on Claude Platform: an access token can't read a message that was sent with a user profile, and the request returns 404.

There is another place to look. Anthropic writes that message's Transcript file to the workspace's Case bucket, provided the workspace has one. The engineer can make the script handle these messages by opening the Transcript file in the Case bucket in place of calling the API with the token.